**Q: What counts as "one" in one change per round? I'm hill-climbing a Claude app's eval and my idea needs edits in four spots.**

The unit is the hypothesis, not the edit. One change means one hypothesis about why cases fail, shipped as one patch and kept or reverted whole, however many places it touches. If all four edits follow from a single explanation of the failure, they form one change, and they stay or go together after the eval run.

Unrelated fixes bundled into the same patch do not qualify. The only round that groups them is the breadth pass, which exists for gaps that are each too small to measure alone.